Five of the 24 tools in Claude's integration with the Vybit notification platform sit outside its groups for notification endpoints, subscriptions, sounds and logs. Three share the word "peep" in their names, and two stand alone:

```
peeps_list
peep_get
peep_create
meter_get
get_current_time
```

They are part of the tool list shown for the Vybit Notifications plugin in the Claude marketplace.